Workspace member removal in the Claude Console takes place on the Members page. Start by selecting the workspace in the **Workspace** dropdown menu; if the menu shows **All**, the **Remove member** command removes the person from the organization itself. With the workspace selected, open the three-dot **More actions** menu at the end of the member's row, choose **Remove member**, and confirm with **Remove**. Organization admins and billing members can't be removed from workspaces for as long as they hold those organization roles.